You edited `instructions` on a Claude Tag channel in Terraform, the apply failed, and the new text was never stored. One cause is a restricted runner pool. If the channel stores one and your configuration omits `environment_id` or names something else, the apply would clear or change the pool's ID, so the resource's entire set of changes is dropped. Workspaces follow the same rule, as do first applies and `settings = {}`. The failure is reported as `runner_pool_restricted`. The Claude Tag API is in beta and serves Claude Enterprise organizations only.